The Zoom plugin's `rivet-sdk` skill separates two server-side cases. When the user wants a Node.js server that combines Zoom auth, webhooks and API calls with minimal glue code, it tells Claude to use Zoom Rivet, the Node.js framework that bundles those pieces. When the user only needs direct API calls from an existing backend, it tells Claude to chain with the plugin's `rest-api` skill. The plugin is partner-built and lives in anthropics/knowledge-work-plugins.